Gabriel, a backend developer at a travel agency, wants to try running Claude's coding sessions on his own Mac without colleagues' work landing there. His organization has a Claude Code self-hosted environment (public beta on Team and Enterprise plans), so he can start a runner, the process that executes sessions on his machine, locked to his account. It needs Claude Code v2.1.224 or later.

```bash
claude self-hosted-runner --environment-secret-file '/etc/claude/environment-secret' --base-dir '<writable-dir>' --lock-to-account '<your-email>'
```

`<your-email>` is the address Gabriel uses at claude.ai, and it makes the runner take only his sessions. `<writable-dir>` is an absolute path dedicated to the runner, and the secret file holds the environment's secret.

Started this way, the runner exits after serving one session, not after each turn, so it stays up for follow-up messages. To serve more sessions, Gabriel starts the runner again each time it exits.